What exactly crosses the wire when an AWS workload signs in to Claude? An engineer at an escape-room company, whose hint generator runs on EC2, wants to see the request in raw HTTP. Under Workload Identity Federation (WIF), the Claude API endpoint `https://api.anthropic.com/v1/oauth/token` accepts a JSON Web Token (JWT) signed by AWS and returns an access token. The JSON body looks like this, with the AWS token in `assertion`:

```json
{
  "grant_type": "urn:ietf:params:oauth:grant-type:jwt-bearer",
  "assertion": "$JWT",
  "federation_rule_id": "fdrl_...",
  "organization_id": "00000000-0000-0000-0000-000000000000",
  "service_account_id": "svac_...",
  "workspace_id": "wrkspc_..."
}
```

The four ID fields name the Anthropic federation rule, organization, service account and workspace. When the exchange works, the response holds `access_token`, a value that begins with `sk-ant-oat01-`, and `expires_in`, a number of seconds. A refused exchange can return an opaque `401` `authentication_error`, whose reason is on the Claude Console's authentication history page.